**Where do I keep Claude's authorization request while the user is off signing in? A single session slot?**

Keep it in the browser session, but under its own key. In connector sign-up with Claude (part of the signing in with Claude beta), Claude's request is the one that arrives at your authorization server asking for access to the person's account with you. Validate it first, exactly as you would any authorization request from another client.

Next, generate a new random value and store the request under it, together with the current time. Pass that value along in each page you show. If the person has two tabs open, the value tells you which saved request each tab belongs to, so they don't get mixed. The saved time matters later, because Claude's request lasts 30 minutes.